The quality bar, in the `/claude-api latency-optimize` workflow, is the eval score a latency change must reach when it can alter a Claude application's answers. By default the bar is no worse than today's score, allowing for normal run-to-run noise. If the user allows a quality drop, the bar becomes a floor: the number the user gave or, when they gave none, the eval's passing score.